**"Walk me through the intake" and "Push back where I'm vague"**

These two phrases shape a new-role intake in Claude Cowork. "Walk me through the intake" asks Cowork to interview the hiring manager before drafting, so the role spec is built from the manager's answers and not guessed from a job title. "Push back where I'm vague" gives Cowork permission to do what a good recruiter does, such as noticing when "strong communicator" needs to become a testable signal.